Two conditions together bring a cloud sandbox with `limited` networking under the Claude API restrictions in Claude Managed Agents (beta). First, code in the sandbox is able to reach `api.anthropic.com`. Second, that code actually calls the Claude API. The setting to inspect for the first condition is `allowed_hosts`. Java and PHP developers will find it as `allowedHosts`, while C# and Go developers should look for `AllowedHosts`.